**`AnthropicGoogleCloud` in Python**

`AnthropicGoogleCloud` is the Python SDK client for Claude Models on Google Cloud (Anthropic managed), and it is in beta. It resolves Google credentials and builds the base URL from the project, location and workspace ID. Putting its import and constructor in place of the Claude API ones lets a Claude API code sample run on this offering. The example below calls Claude Opus 5.6 and passes no constructor arguments, so settings such as the workspace ID come from environment variables.

```python
from anthropic import AnthropicGoogleCloud

client = AnthropicGoogleCloud()

message = client.messages.create(
    model="claude-opus-5-6",
    max_tokens=1024,
    messages=[{"role": "user", "content": "Hello, Claude"}],
)
print(message)
```